**Where token usage and text sit in a batch results file**

*Want per-request token counts from a finished Claude batch. What's the file layout, and where do usage and the reply text live?*

The Message Batches API delivers results as `.jsonl`: every line is a valid JSON object for a single request. A line has your `custom_id` and a `result` with a `type`. When the type is `succeeded`, `result.message` carries fields such as `id`, `role`, `model`, `content`, `stop_reason`, `stop_sequence` and `usage`.

```jsonl
{"custom_id":"my-first-request","result":{"type":"succeeded","message":{"id":"msg_01FqfsLoHwgeFbguDgpz48m7","type":"message","role":"assistant","model":"claude-opus-5-6","content":[{"type":"text","text":"Hello! How can I assist you today? Feel free to ask me any questions or let me know if there's anything you'd like to chat about."}],"stop_reason":"end_turn","stop_sequence":null,"usage":{"input_tokens":10,"output_tokens":34}}}}
```

Token counts are `input_tokens` and `output_tokens` under `usage`, and the reply is in `content`.